Every month Ingrid, an engineering director at a retail company, opens her organization's analytics dashboard to see how her teams use Claude Code. This month the numbers for most developers stop partway through, although she knows they work with it daily.

The cause is a change IT made that week: it added `"DISABLE_TELEMETRY": "1"` to the `env` block of Claude Code managed settings, the settings an organization deploys to its developers. That variable turns off the telemetry Claude Code sends to Anthropic, and once telemetry is off, Claude Code no longer sends the usage data that the analytics dashboard is built from.

The effect covers the developers whom the policy reaches, which explains why a few people on machines outside the rollout still show up. Ingrid and IT now have to choose between keeping telemetry off and getting dashboard data for those developers.